**Where Claude Code stores output styles, and what happens when a session skips that location**

Output styles in Claude Code are written to local settings, so they depend on the session loading those settings. When a session runs without them, Claude Code responds with `Output styles are saved to local settings (.claude/settings.local.json), which this session doesn't load`. As that text shows, the file that holds the local settings is `.claude/settings.local.json`.